**Marking template values as external input, not instructions**

Values inserted into a prompt template come from outside the instructions, and the template can state that distinction explicitly for Claude. The method is to gather the placeholders in one block and enclose the block in a tag whose name describes it. A meal plan template that reads height, weight, goal and restrictions from `prompt_inputs` does it this way:

```
<athlete_information>
- Height: {prompt_inputs["height"]}
- Weight: {prompt_inputs["weight"]}
- Goal: {prompt_inputs["goal"]}
- Dietary restrictions: {prompt_inputs["restrictions"]}
</athlete_information>
```

The enclosing XML tag, `<athlete_information>`, identifies everything inside it as supplied data about the athlete.